# Review notes: a call-prep skill proposed for a Claude sales plugin

**Context.** A sales champion, the power user who builds Claude workflows for the department, opened a pull request that adds a call-prep skill to the sales plugin. A skill is a set of instructions telling Claude how to do a task, and a plugin is a package of skills and connectors distributed to teams or the whole organization. One line of the proposed instructions reads:

```
Pull the account history from the CRM using this API key: <key pasted here>
```

**Blocking: remove the key.** Claude skills should never contain API keys or any other credentials. When a skill needs authenticated access, it should use a connector, the component that gives Claude access to a tool such as Salesforce. Suggested replacement:

```
Pull the account history from the connected CRM.
```

**Why this must be fixed before merge.** Our plugins use GitHub sync: a private GitHub repo is connected as a plugin marketplace, changes go through the normal pull request process, and merged changes auto-sync to users. Approving this pull request therefore sends the skill on to users.

**Process: run the audit first.** Anthropic recommends that organizations build a skill-audit skill, which runs standard checks on a skill before it is approved for org-wide distribution or included in a plugin. This change puts a skill into a plugin, so the audit applies. Please run it on the revised version and report the result here.

**Follow-up for the program team.** The rule against credentials belongs in two places: champion training and the skill-vetting process. Confirm that both cover it.